The header `anthropic-beta: ce-plugins-2026-09-01` is accepted by Get Plugin Marketplace (`GET /v1/organizations/plugin_marketplaces/{marketplace_id}`), an endpoint of the Claude API's Plugins API, but it is not required. Leaving it out has one consequence: the request must then send the `anthropic-version` header, for example `anthropic-version: 2026-10-21`. The Plugins API is offered to Claude Enterprise organizations only, and organizations with HIPAA readiness enabled are excluded.